**The wheel does nothing in iTerm2, but `PgUp` and `PgDn` work**

This symptom in Claude Code's fullscreen rendering (research preview) suggests that the terminal isn't passing mouse events along. Wheel scrolling only works when the terminal forwards them, and so in iTerm2 do selecting text and clicking a collapsed tool result to expand it. While most terminals comply as soon as an application requests mouse events, iTerm2 controls this separately for each profile. The fix is to open Settings → Profiles → Terminal and turn on Enable mouse reporting.